**The agent gets the advice, the reviewer panel doesn't**

Imagine a debugging panel that prints each piece of advice a Claude Managed Agents (beta) agent receives from the second model it consults. After a migration, the panel may show a placeholder even though the agent still reads the advice in full. Visibility to the client varies with the consulted model, and a new agent model might form a valid pair only with one whose advice the client can't see. Look into consultation behavior before switching either model. The setting behind this is the advisor model.